**Q: I was about to write Go code that looks up each memory store's `MountPath` and appends it to `AllowedRoots` before my `EnvironmentWorker` handles a session. Good plan?**

You can drop that code. On a self-hosted Claude Managed Agents environment (beta, header `managed-agents-2026-04-01`), `EnvironmentWorker` adds the session's memory store directories to `AllowedRoots` on its own. `AllowedRoots` is the `AgentToolContext` option that lists directories, beyond the working directory, that the file tools `read`, `write`, `edit`, `glob` and `grep` can reach.

Each attached store gets a local copy at `/mnt/memory/<store>/`, for example `/mnt/memory/user-preferences/`, and the worker makes that path reachable without any entry from you. The Python and TypeScript workers behave the same way with `allowed_roots` and `allowedRoots`.